# Where the images of a Claude Enterprise MCP tunnel come from

A Docker Compose MCP tunnel runs on two container images: `tunnel-gateway`, which is the proxy, and `tunnel-client`. The Compose file never names a registry. It reads the addresses from `.env`:

```yaml
  setup:
    image: ${PROXY_IMAGE:?}
  mcp-proxy:
    image: ${PROXY_IMAGE:?}
  tunnel-client:
    image: ${TUNNEL_CLIENT_IMAGE:?}
```

The `${VAR:?}` form is used for every `.env` value in all three services, including flags such as `--tunnel-id=${TUNNEL_ID:?}` on `setup` and `-tunnel-domain=${TUNNEL_DOMAIN:?}` on `mcp-proxy`. Changing where an image comes from is thus an edit to `.env`, and there are three possible origins.

**Anthropic's public registry.** This is the starting point, with the verified digests in place of the placeholders:

```
PROXY_IMAGE=us-docker.pkg.dev/anthropic-public-registry/images/tunnel-gateway@<gateway-digest>
TUNNEL_CLIENT_IMAGE=us-docker.pkg.dev/anthropic-public-registry/images/tunnel-client@<client-digest>
```

**A private registry that holds a copy of the release.** Both variables take the addresses of your copies. This applies to a first install and to later installs alike.

**Images that you built for a forward proxy.** A forward proxy is an intermediary that some networks place in front of outbound connections. Each image built for it is written as `<repository>@<digest>`. Your `tunnel-gateway` build belongs in `PROXY_IMAGE`, and your `tunnel-client` build belongs in `TUNNEL_CLIENT_IMAGE`. Every host that runs the stack has to be signed in to your registry.

Because `setup` and `mcp-proxy` both read `PROXY_IMAGE`, a single change to that variable moves two services to the new address.